**Q: My agent barely calls any tools, but the chat with the user runs for ages and the context still balloons. I thought compaction was just for trimming tool output. Would it help here?**

Yes. Dropping old tool output is the job of tool-result clearing, a different strategy. Compaction, which summarizes a conversation and restarts from the summary, handles all context growth and not just tool results. That covers the agent's own reasoning text, the back-and-forth with the user, and the decisions made over a session, which is exactly what is piling up in your case. The price is inference: a summarizer model has to run to produce the summary. Anthropic's API includes first-party support for compaction.